**Trusting the key set at `jwks_uri`**

`jwks_uri` is where a self-hosted Claude Managed Agents deployment's key set is found. The authorization server's administrator gets that key set and the deployment's issuer URL from the operator, then trusts both for workload authorization grants (the JWTs that the deployment trades for access tokens). A key set that the server fetches may be kept for 5 minutes at most. One that was pasted in must be replaced at once with each whole new set, in any registered client as well.